`classification_prompt` is the f-string that the Python function `classify_support_request(ticket_contents)` builds in Anthropic's ticket routing example for the Claude API. Its opening words give Claude a role, and it embeds the ticket inside `<request>` tags. A shortened version:

```python
def classify_support_request(ticket_contents):
    classification_prompt = f"""You will be acting as a customer support ticket classification system.

        Here is the customer support request you need to classify:

        <request>{ticket_contents}</request>
        """
```

TypeScript, C#, Go and Java versions name the inserted variable `ticketContents`, and PHP uses `$ticketContents`.